An in-house lawyer trying Spellbook for the first time asks two questions: does the product keep the contracts it processes, and can its agents change or reach parts of a document she didn't point them at? Anthropic's case study on Spellbook answers both. Zero data retention applies across Spellbook's product. Spellbook also keeps its Claude-powered agents' reach deliberately narrow, with edits confined to specified paragraphs. The stated purpose of that limit is that a customer's contract can't leak. For her, this means the agent revises the paragraphs it has been given to work on and its editing stops there.